**When the letter case of a SQL name matters**

Whether a MySQL table name is case-sensitive depends on the platform: on Linux it is, and on Windows it is not. Snowflake follows a different rule based on quoting. An unquoted identifier is uppercase by default, so a mixed-case name has to be written with double quotes, as in `"Column_Name"`, to be case-sensitive. Both rules are stated in `references/sql-dialects.md`, the SQL dialect reference of the data-context-extractor skill in the data plugin of Anthropic's knowledge-work-plugins GitHub repository.